**Q: If I tell legal-builder-hub my role once, I shouldn't have to repeat it for each plugin I add later. Is that how it works?**

Yes, that is the design. The `cold-start-interview` skill in `legal-builder-hub` (anthropics/claude-for-legal) begins with Part 0, which asks who is using the plugin and what is connected. It writes those answers to the plugin config under two headings, `## Who's using this` and `## Available integrations`. The first holds the Role signal, meaning whether you are a lawyer or legal professional, or a non-lawyer with or without attorney access. Plugins installed afterward can read the role from there instead of asking again. Skills that have a non-lawyer mode read it too, and the `recommend` and `qa` outputs are structured for non-lawyer readers when appropriate.